Tushara Fernando spoke at Code with Claude London about Man Group, a regulated investment firm, and described what made AI-researched trading signals possible there. Two things were credited: a governed skills framework and a core data layer. According to the description of the session, these taught Claude Code how Man Group's quants (quantitative analysts) have worked for decades.